The crossword-puzzle-maker component is one of two items included in Crossword Puzzle Maker, Pagespool's plugin in the Claude marketplace. Its description says to use it when someone wants a crossword puzzle to print. Four kinds of input are named: a list of words, a topic, a vocabulary unit or facts about a person. The description's examples include a worksheet for a class, practice for a language and a birthday.